School timetabling software built in TypeScript relied on Claude calling a room-booking tool server. Then the company's admin turned off **Allow access to the MCP connector** in the Claude Console, and the developer assumed Model Context Protocol (MCP) tools were gone entirely.

That setting covers the MCP connector, the beta feature that reaches remote servers through the `mcp_servers` parameter. It doesn't affect MCP clients that you run yourself. The app can connect to the room-booking server with its own client and use the Anthropic SDK's client-side MCP helpers:

```bash
npm install @anthropic-ai/sdk @modelcontextprotocol/sdk
```

In TypeScript, `mcpTools(tools, mcpClient)` converts the server's tools into Claude API tools for `client.beta.messages.toolRunner()`, which handles tool execution automatically. The request no longer includes `mcp_servers`. Python, C#, Go, Java, PHP and Ruby have equivalent helpers, such as Python's `async_mcp_tool(tool, mcp_client)`. The Rust SDK has none.